The unified HIPAA configuration on Claude Enterprise plans changes more or less depending on the starting point:

- **Chat only:** many settings turn off and some features become unavailable.
- **Claude Code and Cowork (local mode):** coverage is kept and no usable feature becomes unavailable. Up to four kinds of settings turn off if they are on, and an Owner can restore them in Organization settings.
- **HIPAA not enabled:** the chat-only changes apply, plus the limits that come with enabling HIPAA.
- **Zero data retention (ZDR) for Claude Code:** the account team helps replace ZDR first, then the chat-only changes apply.